**Precedence and enforcement of `toolPolicy`**

`toolPolicy`, the per-tool approval setting on a `managedMcpServers` entry in Claude Desktop on 3P (third-party deployments), is a managed policy, and managed policies take precedence over grants that a user makes. Enforcement happens in the desktop host process, not only in the prompt UI. The values it enforces for each tool are `"allow"`, `"ask"` and `"blocked"`.